**From a fresh scaffold to an exposed agent**

Before a new commerce agent is exposed, `docs/deployment.md` and `docs/safety.md` in anthropics/commerce-agents are to be read. Earlier tasks include committing the scaffold and decision record together, checking that the packages are vendored or pinned in `requirements.txt` at the recorded ref, and resolving the TODOs for stubs, session store, and checkout handoff. A flow is then added with either of these commands, and `/author-commerce-evals` follows after a flow works:

```
/add-commerce-flow search-discovery
/add-commerce-flow performance-insights
```

This list is the hand-off printed by the commerce-builder plugin's `/scaffold-commerce-agent` command.